Price-comparison agents at a used-car listing site reach out to the open web from their sandboxes. Nobody ever configured outbound traffic on the Kubernetes cluster, because the default in 0.14.0 suited them. The team wants the same behavior on 0.20.0.

The choice now has to be written down. When self-hosted Claude Managed Agents on Kubernetes is upgraded from 0.14.0 or earlier, `helm upgrade` requires `egress.mode`, and it must appear in every sandbox values file (such as `cma-values.yaml`). To keep the old default, the team uses three settings together:

- `egress.mode`, set to `publicInternet`
- `egress.clusterCIDRs`
- `egress.cmaServer`

The site has one sandbox values file for its crawling environment and another for testing. Both need the setting before the team runs `helm upgrade` for them.